**Credentials and remote machines with `ant beta:sessions connect --web`**

*Two questions about the browser viewer for Claude Managed Agents sessions. Does the page get my credentials? And if ant runs on a server with no browser, can I open the URL from my laptop?*

The answer to both is no. With `--web` (ant CLI 1.32.0 or later), your credentials stay inside the CLI. The page talks only to the local `ant` process, and that process makes the API requests.

The local server that hosts the viewer refuses connections from other machines, so your laptop's browser can't connect to it. On a machine without a browser, leave off `--web` and use the terminal view:

```bash
ant beta:sessions connect sesn_011CZkZAtmR3yMPDzynEDxu7
```